# Worked example: chasing a critical memory warning in Claude Code

Priya has been refactoring in one Claude Code session for most of the day when a critical memory usage warning appears. That warning means the session's heap memory has passed 2.5GB.

**Step 1: free the memory.** Priya uses fullscreen rendering. `/compact` frees memory only outside that mode, so she takes the other route. She exits Claude Code and resumes from her shell:

```bash
claude --continue
```

Her conversation comes back in a fresh process. Memory use is now below 2.5GB, which is the condition for the warning to disappear.

**Step 2: test the extensions.** Later, usage climbs again. Priya has a plugin, two MCP servers, and a hook configured, and any of them could be the source. She restarts Claude Code like this:

```bash
claude --safe-mode
```

Had usage dropped, she would have moved on to debugging her configuration to identify which plugin, MCP server, or hook was responsible. In her case usage doesn't drop.

**Step 3: look at what holds the memory.** She has compacted and restarted by now, and memory is still high, so a heap snapshot is the next tool. She types `/` and can't find the command in the menu, because it is hidden there. Typing it in full works:

```text
/heapdump
```

Priya keeps the resulting `.heapsnapshot` file on her own machine, since it includes names from her data and must not be shared.